**Authentication and serialization: what a Python tool script for Claude sets up first**

Two needs shape the first lines of a tool-using Claude API program in Python. One is a client with an API key: the key lives in the environment as `ANTHROPIC_API_KEY`, and the SDK client picks it up from there. The other is turning a tool's output into the `content` of a `tool_result` block, as in:

```python
"content": json.dumps(result),
```

Serialization is covered by `import json`. The API connection comes from `import anthropic` followed by `client = anthropic.Anthropic()`.